Cart size in the reference shopping agent of anthropics/commerce-agents is limited in two places because the session lock guarding it works only per process. The `StorefrontBackend` cart methods therefore enforce the limits too, and the backend also owns eligibility, pricing and inventory for the shopping and merchant roles alike. The limits live in `shopping_agent/config.py`: `max_cart_lines` for the whole cart and `max_quantity_per_item` for a line as it stands after the write. On the agent side, the function applying them under the lock is `gated_add_to_cart` in `shopping_agent/gates.py`.